**The `document` dictionary for PDFs sent to Claude on Amazon Bedrock**

The `document` dictionary describes a PDF inside a user message for Claude on Amazon Bedrock. Its `"format"` key is set to `"pdf"`, and its `"name"` key gives the document a name, such as `"earth"`. The `"source"` key holds the file's raw bytes as `{"bytes": file_bytes}`. A fourth key, `"citations": {"enabled": True}`, turns on citations, which show where Claude found its information. In Python it looks like this:

```python
with open("./earth.pdf", "rb") as f:
    file_bytes = f.read()

{
    "document": {
        "format": "pdf",
        "name": "earth",
        "source": {"bytes": file_bytes},
        "citations": {"enabled": True}
    }
}
```